**Troubleshooting: features that behave differently after CMEK setup on Claude Platform**

Customer-managed encryption keys (CMEK) encrypt stored Claude Platform data with your own key. The symptoms below are expected effects of that setup.

**Playground History and Share are unavailable.** The Playground in the Claude Console has both turned off in any workspace that uses your key. Prompts and responses you create from then on aren't saved in the browser, so copy anything you want to keep to another place.

**Structured outputs or `strict: true` tools stopped working.** Check the model. With Claude Fable or Claude Mythos models, CMEK organizations have structured outputs turned off, and the `strict: true` setting on tools counts as part of that feature. The restriction doesn't apply to other models, where anything structured outputs store at rest is encrypted with your key.

**An organization webhook endpoint is missing events.** Organization webhooks (beta) remain available on the Claude API with CMEK, so the feature itself hasn't been removed. Check whether Anthropic can use the key on your Default Workspace. For as long as it can't, the endpoints that depend on that key lose their events.

**The Feedback option can't be turned off.** No setting disables Claude Console feedback. The ratings and comments that members choose to send through **Feedback** are encrypted with Anthropic's key, even when CMEK is in place.